Changing persistent UI state in the email-agent demo's design means working with the whole object: an action or listener reads the full state, alters it and writes the full state back. The UI State and Components Specification in anthropics/claude-agent-sdk-demos provides two TypeScript operations for this, and the second one, `uiState.set`, performs the write of the entire state.

```typescript
uiState.get<T>(stateId: string): Promise<T | null>
uiState.set<T>(stateId: string, data: T): Promise<void>
```